`autoPager()`, chained onto the session event list call in the Anthropic Java SDK, produces something a `for` loop can iterate over. This is how a Java client polls a Claude Managed Agents session's events as an alternative to holding an SSE stream open. The list call belongs to the beta namespace and takes the session ID. Every event returned reports its kind through `event.type()`, which the example prints next to the event itself.

```java
for (var event : client.beta().sessions().events().list(session.id()).autoPager()) {
    System.out.println(event.type() + ": " + event);
}
```